**Q: Multiple workers on one event inbox, yes or no? And what about events that land mid-run?**

No. Anthropic's guide "Building always-on agents" says an event inbox, the durable list that event sources write to, should have only one active worker at a time. The restriction prevents two runs from duplicating work or overwriting each other. When a new event shows up while a run is in progress, the guide offers three options: push it to the next run, fold it into the current run, or interrupt and restart. For more parallelism, the guide suggests splitting inboxes further than its starting point of one per user.